A deployment script at a ticket-resale marketplace sends only the fields that differ from the stored configuration. It has just pushed a type change to the pricing agent, which now has no helpers and never asks its consulting model anything.

Sending only the difference fails for this particular change in Claude Managed Agents (beta). The update that takes an agent from `coordinator` to `multiagent_20261001` replaces the entire `multiagent` block, and whatever is missing takes its default. Without `subagents.predefined_agents`, the list becomes empty and the listed subagents are lost. Without `advisor`, the advisor model is disabled.

The script should special-case the move and send the agent list and the advisor along with the new `type`. After the agent is on `multiagent_20261001`, a setting omitted from a later update keeps its stored value. The pricing agent is repaired by sending both settings again.